A plumber's homemade mail filter alerts on the word "urgent." It fires for sales promotions and stays silent when a customer writes that water is coming through the ceiling.

The listener-creator skill in Anthropic's Email Agent Demo steers away from this design. It tells Claude to default to `context.callAgent()`, the method that asks a model to analyze an email, for decisions such as urgency. It marks this pattern as one to avoid:

```typescript
// const isUrgent = subject.includes("urgent") || subject.includes("asap");
```

According to the skill, hard-coded keyword lists are brittle and prone to false positives, while AI classification provides better accuracy and adaptability. The skill's preferred prompt asks, "Is this email urgent or time-sensitive? Consider context, not just keywords."